**Does changing thinking settings mid-chat matter for prompt caching? I assumed only message content counted.**

*Our Claude API app has a "think harder" toggle that users flip whenever they like, and cache hits have vanished.*

Request settings count too. Varying the thinking configuration between requests is a likely cause when every request turns into a cache miss, and so is varying the effort level, which is set through `output_config.effort`. Your toggle is a prime suspect if it changes either one.

Hold both constant for the life of a cached conversation: pick the thinking configuration and effort level when the conversation starts and resend the same values on each request. Check `tool_choice` while you're there, since varying it between requests can cause the same symptom.